Before letting anything clear her Gmail, Leila, a product designer, wants to see what would go. She still likes one newsletter and follows a design tool's updates, and she doesn't want them swept up with the rest.

Claude in Chrome, the Chrome extension, supports this when her prompt asks to review the list before deleting. It reports the flagged emails with counts by category and by sender. A result might show 847 matches, including 312 from retailers and brands, with Morning Brew at 67 emails and Figma updates at 19. It also names what it left alone, such as emails from people or messages with attachments, then asks whether to delete everything or keep some senders.

Leila answers in plain words: "Keep Morning Brew and the Figma updates. Delete everything else."